Having `AWS_REGION` in the environment is not enough for the `ant` CLI to choose Claude Platform on AWS, a platform it supports from version 1.42.0. Selection takes the workspace ID, the `--aws-region` flag or an AWS API key. That last option is a key generated in the AWS Console, which replaces SigV4-signed requests. It reaches `ant` through a pipe into `--aws-api-key-stdin` or through the variable `ANTHROPIC_AWS_API_KEY`.

```sh
echo "$KEY" | ant --aws-api-key-stdin models list
```